Fatima's consultancy delivers an invoicing agent to clients on different clouds. She has been maintaining a separate JSON payload file per cloud, on the assumption that each one wants the update shaped its own way.

A single payload is enough. The Managed Agents Update Agent call, sent with the beta header `anthropic-beta: managed-agents-2026-04-01`, takes the same body on the direct Claude API, on Claude Platform on AWS and on Google Cloud (Anthropic managed), for instance:

```json
{
  "description": "updated",
  "system": "You are a general-purpose agent that can research, write code, run commands, and use connected tools to complete the user's task end to end.",
  "version": 1
}
```

Only the URL, the authentication and the way the workspace is named differ. Fatima still sets `version` for each agent from a create or retrieve response, since the update fails when a supplied `version` does not match the server's current one. Omitting it applies the update unconditionally.